**Sherlock and Lumos**

Sherlock and Lumos are two internal tools that Money Forward built with Claude Code, as reported in Anthropic's case study on the company. Sherlock serves incident response: it helps investigate incidents by searching logs and surfacing past cases. Lumos is an AI agent that automatically fixes Kubernetes issues and submits a pull request (PR) within five minutes.